**True or false? A self-test on Claude Models on Google Cloud (Anthropic managed)**

The statements cover the beta SDK clients, raw HTTP and the `ant` CLI on the Anthropic-operated platform, not Vertex AI.

**"A project ID is all an SDK client needs."**
False. It also needs a workspace ID in `ANTHROPIC_GOOGLE_CLOUD_WORKSPACE_ID` or a base URL in `ANTHROPIC_GOOGLE_CLOUD_BASE_URL`. With both missing, the client raises an error.

**"Finding the workspace ID takes Claude Console access, yours or someone else's."**
True. The `wrkspc_` value appears under Settings > Workspaces, and a developer without access must ask a person who has it.

**"A raw HTTP request should add `anthropic-workspace-id` to be safe."**
False. The workspace ID is part of the URL, which comes from the platform's docs page. The request sends `Authorization: Bearer <Google access token>` and leaves out that header as well as `x-api-key`.

**"Exporting `GOOGLE_CLOUD_PROJECT` puts `ant` on this platform."**
False when it stands alone. `ant` switches once the project, workspace ID or location is set through an `ANTHROPIC_GOOGLE_CLOUD_*` variable or a flag like `--google-cloud-workspace-id` or `--google-cloud-project`.

**"With the Google Cloud variables exported, a forgotten `ANTHROPIC_API_KEY` is harmless to `ant`."**
False. It outranks them, as do `ANTHROPIC_AUTH_TOKEN`, `ANTHROPIC_PROFILE`, `--profile`, `--api-key-stdin` and `--auth-token-stdin`. Unset the variables and drop the flags.

**"An old `ant` can reach the wrong service despite correct settings."**
True. Releases earlier than 1.39.0 ignore the settings and may send requests to the Claude API. Install the latest `ant`, 1.43.0 or later, and remember that `ant apply` has a separate version requirement.